Halfway through a test, the status flips. Connor, a network engineer at a university, ran Claude Code with `claude --permission-mode auto` through the campus LLM gateway and asked Claude to run a shell command. After the reply, the **Auto mode server** row in `/status` changed to `Not reaching this session`.

A change to that value, or to `Disabled`, after Claude replies calls for comparing a logged request and its response on both sides of the gateway. The aim is to find what the gateway removes or changes among the values that auto mode's server-side checks need. Connor also looks for a **Proxy** row in `/status`. If one appears and that proxy inspects HTTPS traffic, it can drop the fields too. In that case he asks the proxy's owner to make the same comparison on both sides of the proxy.